**Worked example: tokens and revocation for two links**

A product using Claude Platform OAuth (in beta) has two links to manage. A company, Acme, has linked its Claude organization for billing. A person, Dana, has signed in with a Claude account. Each link is recorded as a connection with an `ocon_` ID.

**What tokens come back.** For a connection, `auth.claude.com` returns an access token, and with `offline_access` it returns a refresh token as well. Together these are the connection's OAuth tokens.

**What the tokens can do.** Acme's access token bills Acme and no other customer. Dana's access token comes from a sign-in connection, so it can't bill Dana, Acme, or anyone else.

**Ending Acme's link.** The back end calls `https://auth.claude.com/v1/oauth/revoke`. This endpoint implements token revocation (RFC 7009) but accepts more than tokens. The request names its target with one parameter:

| Parameter | Identifies |
| --- | --- |
| `token` | A token |
| `connection_id` | A connection |
| `user_profile_id` | A user profile, the record in your organization that stands for a customer |

The team picks `connection_id` and sends Acme's stored ID. Adding `user_profile_id` to the same request would return `invalid_request`, because only one of the three is allowed.

**If the call returns `503`.** The request didn't finish, and whatever it ended stays ended. The back end retries with backoff using the same parameters. If the app authenticates with a client assertion, the short-lived JWT signed by its identity provider, the retry needs a new one. With `connection_id`, the retry can happen at any time.